An event coordinator named Tomás spends most of his working day in two places, his email and his calendar, both in Microsoft Outlook. A colleague tells him that Anthropic makes something that puts its AI assistant into that program, and he asks what it is called and what part of his work it covers.

The product is Claude for Outlook. It is an add-in, meaning an extra component installed into Outlook, and Anthropic describes it as the Claude add-in for a user's Outlook inbox and calendar. Claude appears in a pane in Outlook beside an email. Those two areas, inbox and calendar, are where Tomás already works. Claude for Outlook is generally available on all paid Claude plans.